The contents of `paused_reason` differ with how a scheduled deployment (a cron-fired agent) in Claude Managed Agents (beta header `managed-agents-2026-04-01`) came to be paused. A call to `client.beta.deployments.pause(id)` sets the value shown below. An unrecoverable session-creation error, such as an archived environment or vault, pauses the deployment automatically, and then `paused_reason.error.type` holds the same value as `error.type` on the failed deployment run. Unpausing clears the field.

```json
"paused_reason": {"type": "manual"}
```